To catch decisions he might need to alter before the implementation begins, Anthropic's Thariq Shihipar has Claude lay out the intended work for review, with attention on the parts likeliest to shift: data models, type interfaces, UX flows. He tends to request this at the point where he believes he is ready to build. In his July 6, 2026 field guide to Claude Fable 5, this step is called the implementation plan.